**`access_denied` on the redirect URI**

`access_denied` is a linking error in Claude Platform OAuth linked billing (beta). The app's redirect URI receives `error=access_denied` together with the app's `state` value, and no connection is made between the customer's Claude organization and the app's user profile. To give the person another attempt, the app creates a new pushed authorization request and sends them to approve again.